**Worked example: refining the position of a "Name" field**

The pdf skill's FORMS.md, in the anthropics/skills repository, illustrates zoom refinement with a "Name" field. Zoom refinement belongs to Approach B (Visual Estimation), the method for scanned forms, and FORMS.md calls it critical for accuracy.

*Starting point.* A first look at the page image puts the field at around (100, 150) in pixels.

*Cropping.* The ImageMagick command has the form `magick <page_image> -crop <width>x<height>+<x>+<y> +repage <crop_output.png>`. The values `<x>, <y>` mark the crop's top-left corner, which is the rough estimate minus padding. The values `<width>, <height>` cover the field area plus about 50px of padding on each side. For this field the command is:

```bash
magick images_dir/page_1.png -crop 300x80+50+120 +repage crops/name_field.png
```

If `magick` isn't available, Claude tries `convert` with identical arguments.

*Reading the crop.* Claude examines the cropped image for the exact pixel where the entry area begins after the label, the point where it ends before the next field or the edge, and the top and bottom of the entry line or box. Suppose the entry box starts at (52, 18) within the crop.

*Converting back.* Measurements inside a crop are relative to the crop, so its offset is added:

- full_x = crop_x + crop_offset_x
- full_y = crop_y + crop_offset_y

This crop started at (50, 120), so entry_x0 = 52 + 50 = 102 and entry_top = 18 + 120 = 138.

Claude repeats the procedure for each field, grouping nearby fields into a single crop when possible.